**How deep should an audit of eval cases go? Our Claude API support bot has around 900 test cases, and I can't tell what to automate and what to read.**

Split the work into three tiers, because 900 cases can't be read end to end the way harness and grader code can. Tier 1 is a short script that covers every case. Tier 2 is a close read of a sample of twenty to fifty cases. Tier 3 is an LLM auditor that makes one isolated model call per case, and it is meant for sets beyond a few hundred items, which includes yours. Tier 3 costs roughly one cheap-model call per case, so get the spend approved before running it.